**Egress rule: apply before or after the runner starts? How do I verify it on a VM?**

Before. The egress rule limits what Claude Code self-hosted runners can reach when they use the self-hosted Agent Proxy (public beta). Apply it by the runners' own tag, account or pod selector, and have it in place before any runner that it selects starts. Every runner you start also needs the proxy's address and its hosts entry.

For a runner running directly on a VM, confirm the result with:

```bash
sudo nft list table inet claude_runner
```

Check two things in the output: that the rule is loaded, and that it lists the proxy's address.